An operations manager wants her staff to bring Claude into their Slack workspace, but she has been holding off because she prefers not to build team routines on a beta product. Her company is on a Team plan.

The product she has been waiting on is Claude Tag in Slack. The Claude Code 2.1.345 notes (December 10, 2026) moved Claude Tag in Slack from beta to generally available on Team and Enterprise plans. Her reason for waiting no longer applies, since her plan is one of the two named. The announcement covered Team and Enterprise only, so a manager on a different plan shouldn't read it as applying to them. For organizations on either plan, internal notes that still call Claude Tag a beta are out of date.